**Q: We use threshold compaction on a message thread. A `compaction` block just came back while an async tool call is still running. How should the next request look?**

Step off the thread, but keep compacting. This applies to a Messages API message thread (beta `message-threads-2026-08-12`) that sends the `compact_20260112` edit, which a thread allows in just one form. When an async call is still in progress at a `compaction` block, send the full conversation with the `thread` field omitted and the `compact_20260112` edit still included. Retain the messages that came before the block, and pass the block back after them. The steps are under "When an async tool call is still running" at `https://platform.claude.com/docs/en/build-with-claude/compaction-threshold.md`.